Ines looks after a repository full of deployment shell scripts and wants Claude to lint them before proposing changes. In her Claude Code cloud session, the `shellcheck` command isn't found.

ShellCheck isn't pre-installed in cloud sessions, so it belongs in the cloud environment's setup script, a Bash script that runs when a new session starts and before Claude Code launches. Two lines are enough:

```bash
#!/bin/bash
apt update && apt install -y shellcheck
```

The `apt` commands work because setup scripts run as root on Ubuntu 24.04. Ines edits her environment, selects the **Setup script** row, pastes the lines, and selects **Save changes**. Cloud sessions are available on Pro, Max, Ultra, and Team plans, and for Enterprise users whose seat includes Claude Code.